**`UserMessageParam`, `AssistantMessageParam`, and `SystemMessageParam` in Java (Claude API SDK v3)**

`UserMessageParam`, `AssistantMessageParam`, and `SystemMessageParam` are the three classes that make up the `MessageParam` union in v3 of the Java SDK, which uses API version `2026-10-21`. They replace the single v2 `MessageParam` class, which had a `role` and a `content`. The nested `MessageParam.Content` class moved to the top level under the name `MessageContentParam`. Adding a `Beta` prefix to each name gives the classes for `BetaMessageParam`. The SDK still sends the same JSON, with one exception: a beta system message now lists `role` ahead of `content`.